A parcel-tracking chatbot depends on a carrier lookup function that sometimes throws. The developer expected a crash, yet the chat continued, and she wants to know what Claude was told.

This is the default behavior of the tool runner, the beta SDK helper that executes the tools Claude calls. An exception thrown by a tool is caught by the runner and sent to Claude as a tool result marked `is_error: true`, which gives Claude the chance to respond appropriately.

The content of that result is limited. It carries the exception's message, and in the Python SDK it carries the exception's type along with the message. The full stack trace is not included. For the chatbot, a message such as "Carrier service unavailable" is what reaches Claude. The trace has to come from logs: the Python SDK logs it through the `logging` module, while other SDKs leave that logging to the tool function.